When a person using Claude for tax questions is ready for expert help, one marketplace plugin says it can put them in touch with tax professionals. Its listing states, "When you're ready for expert help, connect with trusted tax pros." That offer comes from the Intuit TurboTax plugin, which the Claude marketplace also describes as a way to estimate tax refunds.